**Equipping a CentOS 8 or 9 host to compile and run a Zoom meeting app**

Compiling on CentOS 8/9 starts with cmake, gcc and gcc-c++. XCB support comes from four packages: libxcb-devel, xcb-util-devel, xcb-util-image and xcb-util-keysyms. For runtime, OpenGL/Mesa is supplied by mesa-libGL, mesa-libGL-devel and mesa-dri-drivers. All ten are installed with `sudo yum install`, following the Zoom Meeting SDK dependency list in the Linux reference of the partner-built Zoom plugin, which lives in anthropics/knowledge-work-plugins.